**Q: How can I make a Claude Code hook that only does its checking when I switch it on?**

One option is the flag-file pattern that the plugin-dev plugin's hook-development skill describes for temporarily active hooks. The script looks for a marker file in the project and skips its work when the file is absent:

```bash
#!/bin/bash
# Only active when flag file exists
FLAG_FILE="$CLAUDE_PROJECT_DIR/.enable-strict-validation"

if [ ! -f "$FLAG_FILE" ]; then
  # Flag not present, skip validation
  exit 0
fi

# Flag present, run validation
input=$(cat)
# ... validation logic ...
```

`$CLAUDE_PROJECT_DIR` is the project root path. When `.enable-strict-validation` is missing there, the test `[ ! -f "$FLAG_FILE" ]` succeeds and the script runs `exit 0`, the success code, without validating. When the file exists, the script reads the hook's input with `input=$(cat)` and continues to its validation logic.